**PR Steward is on, but it isn't watching anything**

*I switched PR Steward on for our Claude organization and thought that covered all our GitHub repos. The Claude Ship page now says "PR Steward is on but not watching any repositories yet." What did I miss?*

One setup step remains: turn on PR Steward for a repository. Having PR Steward on for the organization doesn't by itself give it any repositories to watch, which is what the message on the **Claude Ship** page (https://claude.ai/admin-settings/claude-ship) is reporting. If the repository that you want is missing when you click **Add**, install the Claude GitHub App on your GitHub organization from **Organization settings > Git providers** and include that repository.